Quotes for heating and cooling installs come from an agent with one trusted helper that sizes equipment. Following an upgrade from `coordinator`, the contractor's developer sees it spinning up helpers that nobody configured and launching background batches.

Those are defaults in Claude Managed Agents (beta). When the update to `multiagent_20261001` leaves out `workflows` and `subagents.inline_agents`, both are enabled. The agent can then start workflow runs, which are programs that run many agents in the background, and define subagents itself. Sending `{"type": "disabled"}` for either setting in the migration update keeps it off. This block disables both:

```json
{
  "multiagent": {
    "type": "multiagent_20261001",
    "subagents": {
      "type": "enabled",
      "predefined_agents": [
        { "type": "agent", "id": "agent_01HqR2k7vXbZ9mNpL3wYcT" }
      ],
      "inline_agents": { "type": "disabled" }
    },
    "workflows": { "type": "disabled" }
  }
}
```

The agent list matters, since disabling `inline_agents` with no agents listed returns a 400 error. Amazon Bedrock accepts only `coordinator`.